**Grader tool access in outcome-driven sessions**

The grader of an outcome-driven session in Claude Managed Agents (beta, header `managed-agents-2026-04-01`) runs without `web_search` and without `web_fetch`. The web tool settings on the agent toolset make no difference to this. Whether an agent sets `allowed_domains`, sets `blocked_domains`, omits both, or configures `max_content_tokens` and `user_location`, the grader has neither of the two web tools.